`RIVET_ACCOUNT_ID` is a core `.env` key in the Rivet SDK reference of the partner-built Zoom plugin for Claude. It stores the account ID for module clients that use Server-to-Server OAuth, abbreviated S2S. The requirement is conditional, marked "S2S only". To find the value, open the Server-to-Server OAuth app in the Zoom App Marketplace and look at its App Credentials.

```env
RIVET_ACCOUNT_ID="..."
```